**Naming a workspace for an organization-scoped key**

Diego's personal Claude key isn't tied to one workspace; it is scoped to his whole organization, a company that makes hiking-trail guides. He wants his `ant` CLI test message to run in the guides team's workspace.

A personal or service account key scoped to the organization needs a workspace specified for the command. The value must be the workspace's `wrkspc_...` ID, so a display name won't do. One way is the `--workspace-id` flag, here with Claude model `claude-opus-5-6`:

```bash
ant messages create \
  --workspace-id wrkspc_01... \
  --model claude-opus-5-6 \
  --max-tokens 1024 \
  --message '{role: user, content: "Hello, Claude"}'
```

The other way is the `ANTHROPIC_WORKSPACE_ID` environment variable, which the CLI reads automatically. It suits a long session in one workspace, since Diego can then leave the flag off each command:

```bash
export ANTHROPIC_WORKSPACE_ID=wrkspc_01...
```